**Our feature touches server, web, mobile, and desktop repos. My instinct is to attach all of them to the Claude Code project so Claude has the full picture. Good idea?**

A smaller set is the recommended setup. In Claude Code Projects (public beta), every cloud thread clones every repository added to the project, whether or not its task touches it. For work spread over many repositories, add only the one or two that nearly every task touches.

Name the others in the project instructions, the brief each new thread starts from, under **Project settings > General > Project instructions**. Claude then knows where the rest of the code lives, and cloud threads start small and pull in other repositories only for tasks that need them. A repository pulled in this way arrives mid-task, so its `CLAUDE.md` isn't there at thread start.